**Q: For an A/B comparison I'd like Claude to see the old and new computer use tools side by side and pick one. Possible?**

Not within one request. The earlier `computer_20251124` tool and the computer toolset `computer_toolset_20260801` can't share a request, so your comparison needs separate requests, each carrying one form. The earlier tool is still usable on the models and platforms that offer it: send the beta `computer-use-2025-11-24` and declare an entry with `name: "computer"`, `display_width_px` and `display_height_px`. The toolset side needs only `{"type": "computer_toolset_20260801"}` and no beta header. Choose a model that accepts both, such as Claude Opus 5. Claude Opus 5.6 and Claude Sonnet 5.6 won't do, since they return a 400 for the earlier tools.